**Once the draft is approved, I assume brief-section-drafter still won't submit it to the court for me?**

That's right. The `brief-section-drafter` skill, which belongs to the litigation-legal plugin in Anthropic's claude-for-legal repository, states that it never files anything. In its list of what it does not do, the entry is: "File anything. Ever." The statement carries no exception.

The skill's work is a first draft of a brief section. The drafting notes that accompany the draft are addressed to the reviewing attorney. They say "Draft only — not a filing" and state that a licensed attorney reviews, edits and takes professional responsibility before the section goes on the docket.